**Returning tool results to a script in a container**

Tool results are destined for a script running in a code execution container, so the request that returns them must carry that container's ID. The Python loop below reads it from `resp.container.id`. It adds a user message of results, produced by your own `run_tools`, when `stop_reason` is `"tool_use"`, continues without one on `"pause_turn"`, and stops on any other value.

```python
container = None
while True:
    resp = client.messages.create(
        model="claude-sonnet-5", max_tokens=4096,
        tools=TOOLS, messages=messages, container=container,
    )
    if resp.stop_reason not in ("tool_use", "pause_turn"):
        break
    container = resp.container.id
    messages.append({"role": "assistant", "content": resp.content})
    if resp.stop_reason == "tool_use":
        messages.append({"role": "user", "content": run_tools(resp)})
```

Here `messages` begins with the user's question and `TOOLS` contains the code execution tool. This is the Claude Messages API loop for programmatic tool calling.